`customer-inquiry-intake`, a skill in Anthropic's Claude for Manufacturing plugin, reads an incoming RFQ (request for quotation) in whatever shape it arrived: a drawing package, a 40-line spreadsheet, a portal export, a phone photo of a marked-up print, or a forwarded thread. It converts the request into one consistent form in which each field cites its file and page. Requirements that were never stated stay apart from those stated two different ways. The skill then tests the job against the plant's real capability, names the constraint if one fails, and recommends bid or no-bid while leaving the decision to the user.